Minutes after setup, an insurer messages the developer of its claims-summary tool: "We sent a test request, and our bucket is still empty. Is it broken?" The developer had just linked a workspace to the insurer's own storage.

An empty bucket right after a request doesn't by itself show a failure. With Enterprise Frontier Safeguards (EFS) on Claude Platform, new objects can take a while to appear in a bucket that the customer holds. The delay applies to Amazon S3 and to Google Cloud Storage.

The developer should tell customers about the wait during onboarding. For this insurer, he confirms that the test went through the linked workspace with the insurer's user profile ID, then asks it to check again later. On Google Cloud Storage, the insurer looks in the customer's own folders.